The `time_bucket_width` parameter changes how many rows the Usage and Cost Analytics API cost endpoint returns per member. Set to `1d` on a query grouped by actor, it produces one row for each day on which a Claude Enterprise member had usage. Collecting every member's full series requires going through all pages. This Python SDK call covers two weeks:

```python
client = anthropic.Anthropic()

cost_rows = client.beta.organization.analytics.cost.list(
    starting_at="2026-06-09T00:00:00Z",
    ending_at="2026-06-23T00:00:00Z",
    time_bucket_width="1d",
    actor_types=["user_actor"],
    group_by=["actor"],
    limit=1000,
)
```